**Claude Desktop shows only the claude.ai login on our Claude for Government laptops**

*Q: Pushed our Claude for Government profile, opened Claude Desktop, and all I get is the normal claude.ai sign-in. No organization option. What broke?*

A: The configuration never reached the app. Usually one of four things happened: the profile was not delivered to the device, a key name is misspelled, a value sits in the wrong location or uses the wrong registry type, or Claude Desktop was not relaunched after the change.

Confirm delivery in your device management console first. Next, generate a diagnostic report (**Help** > **Troubleshooting** > **Generate Diagnostic Report**) to see what the app read. After correcting the problem, fully quit Claude Desktop and reopen it.